After filling in the name, description and parameters for a new operation in the email-agent demo from anthropics/claude-agent-sdk-demos, Yuki got stuck. She tracks lab supply requests and couldn't see where the code that actually runs should go, or what it should be called.

An action file in the demo's UI State and Components System carries its logic in an exported async function named `handler`, next to the exported `config`. The function takes the action's parameters first and an `ActionContext` second, and it returns a `Promise<ActionResult>`. The types `ActionTemplate`, `ActionContext` and `ActionResult` are imported from `'../types'`:

```typescript
// agent/custom_scripts/actions/update-my-state.ts
import type { ActionTemplate, ActionContext, ActionResult } from '../types';

export async function handler(
  params: { name: string },
  context: ActionContext
): Promise<ActionResult> {
  // read and save state with context.uiState, then return the result
}
```

Yuki types `params` to match her `parameterSchema`, which here has one required string, `name`. Through `context` she reaches `context.uiState.get` and `context.uiState.set`.